**Output discipline for a tool that returns `search_result` blocks**

A custom search tool in the Claude API sends its findings back as `search_result` blocks, which Claude can cite by source and title. Two practices govern what it should return. It should pass along only the most relevant results, because returning everything risks context overflow. It should also return an appropriate message when a search fails, for example a plain text block that describes the outcome, such as `{"type": "text", "text": "No results found."}`.